Impact and Confidence, two of the four inputs to the RICE score (Reach x Impact x Confidence) / Effort, each have a fixed scale in the roadmap-update skill of Anthropic's Product Management plugin. Impact measures how much an initiative moves the needle for each person reached: 3 = massive, 2 = high, 1 = medium, 0.5 = low and 0.25 = minimal. Confidence rates trust in the reach and impact estimates: 100% = high (backed by data), 80% = medium (some evidence) and 50% = low (gut feel).